When a company's results can be broken down by business unit, property or segment, a data pack gains a sheet for that detail. It compares performance, reports each segment's revenue and profitability, and lists segment-specific KPIs and key metrics by location or product. Two formats share the sheet: number format for operational metrics, and the formatting of the financial tabs for revenue and EBITDA. The datapack-builder skill in the anthropics/financial-services repository calls it Tab 6, Property/Segment Performance, and marks it "if applicable."